Availability and data handling for interleaved thinking, the Claude feature for reasoning between tool calls, are as follows. The feature is limited to select models, and on those it is either available or in beta. Its zero data retention status is eligible, with restrictions that apply to Covered Models. Its status for HIPAA readiness is also eligible. The endpoint to which these data handling terms apply is `/v1/messages`.